Scoping an RCP (resource control policy) exception tighter than all of account `804820989669` ought to work for Anthropic's access to your S3 bucket, yet Anthropic has observed success only when its whole account was exempted. Whichever form you choose for customer-owned storage in the Enterprise Frontier Safeguards beta, verify it afterward. Several failed checks appear if a policy is still in the way, and the Claude Console action that runs those checks is **Test setup**.